# Worked example: a silent machine and a count that does not add up

This example uses hypothetical numbers to apply two of the OEE sanity checks in `reference/oee.md`, a reference file of the `daily-production-report` skill in Claude for Manufacturing. OEE is Availability × Performance × Quality, computed per asset or per line.

**The missing asset.** Suppose the production plan lists five machines. Four of them each come out at 60% OEE, and the fifth sent no data. Entering the fifth as 0% gives an average of (60 + 60 + 60 + 60 + 0) / 5 = 48%. Leaving it out gives 60% across the four machines that reported.

The 48% is the error that the reference warns about: "A machine with no data is not a machine at 0% OEE." A false zero drags the plant average down and invents a maintenance crisis. Of all its sanity checks, the reference names this one, that every asset in the plan appears in the output, as the most likely to be got wrong. The skill tells Claude to do three things: name the fifth machine as not reported, leave it out of the average, and say that it was left out.

**The unbalanced count.** Suppose one of the four machines shows a total count of 1,000, with 940 good, 30 scrap and 20 rework. Those three figures sum to 990, which is 10 short of the total. The reference reads a mismatch between total count and good plus scrap plus rework as a sign that two data sources disagree. Claude's instruction is to report the discrepancy, so the gap of 10 parts goes into the report.